A solutions architect is sketching an agent for a travel agency. Its tools live in different places: one is launched as a command, two sit behind URLs, and a few are functions in the app itself. He wonders whether one configuration type handles all of them.

In the TypeScript Agent SDK, `McpServerConfig` is the configuration type for MCP servers, and it is a union of four types:

```typescript
type McpServerConfig =
  | McpStdioServerConfig
  | McpSSEServerConfig
  | McpHttpServerConfig
  | McpSdkServerConfigWithInstance;
```

The `type` field differs for each. `McpStdioServerConfig` uses `"stdio"` (optional there) and takes a `command`. `McpSSEServerConfig` uses `"sse"` and `McpHttpServerConfig` uses `"http"`, each with a `url`. `McpSdkServerConfigWithInstance` uses `"sdk"` and describes an in-process server, the kind that `createSdkMcpServer()` returns. He picks the matching shape for each server and names it under the `mcpServers` option of `query()`.